**Do I have to use the tool runner with the SDK browser toolset?**

*I already have my own agent loop and don't want to replace it. Can the browser toolset class work inside it?*

It can. The browser toolset class, in beta in the Anthropic Python and TypeScript SDKs, works without the tool runner, the SDK helper that can run the agentic loop for you. Call `client.beta.messages.create` in your own loop, include the toolset in `tools`, and answer every member call (a browser action such as `navigate`) through the toolset's `tool_result` method. TypeScript names that method `toolResult`.

```python
response = client.beta.messages.create(
    model="claude-opus-5-6",
    max_tokens=1024,
    tools=[browser],
    messages=messages,
)
# for a tool_use block `call` that belongs to the toolset:
result = browser.tool_result(call)
```

Here `browser` is an instance of your driver, a subclass of `BetaAbstractBrowserToolset20260801`. Your loop must also stop running a turn's calls at the first failure.